Whether a commit snapshot exists for the target date is what separates the two historical balance reports in TRES Finance. A commit snapshot holds the data that was collected at a given time. Archives, with API type `ARCHIVED_BALANCES`, depends on one and has no data for a date that lacks it. The report that works with no prior commit, because it reconstructs the balances, is Asset Balances + Time Capsule, whose backend report type is `HISTORICAL_BALANCE`. This distinction comes from the tres-report-advisor skill in the TRES Finance plugin for Claude Code.